Mandla Sutherland schedules unloading crews at a warehouse, so he thinks in individual steel boxes. Paperwork about whole consignments is someone else's job. He asks which parts of an ocean tracking add-on for Claude deal with the boxes themselves.

In the Terminal49 plugin from the Claude marketplace, seven of the 13 tools have the word container in their name. Three start with get: `get_container`, `get_container_route` and `get_container_transport_events`. The other four are `list_containers`, `search_container`, `track_container` and `summarize_containers`.

These names line up with the listing's description, which says that Terminal49 helps users find and monitor containers and inspect routes and transport events. For Mandla's planning, the seven container tools are the group to look at first.